**Q: Am I right that the Valuation Reviewer plugin bundles several skills rather than being one single tool?**

Yes. The Claude marketplace listing for Valuation Reviewer on claude.com shows four skills plus one more component. The skills are `ic-memo`, which drafts investment committee memos for private equity deal approval; `portfolio-monitoring`, which tracks portfolio company performance against plan; `returns-analysis`, which builds sensitivity tables of deal returns; and `xlsx-author`, which writes a .xlsx file to disk. Listed separately from those four is a component named `valuation-reviewer`, which ingests a fund's general partner (GP) valuation packages, runs them through the valuation template, and stages limited partner (LP) reporting.